`EncryptThroughS3` (ingest role), `DecryptThroughS3` (read role) and `EncryptAndDecryptThroughS3` (maintenance role) are KMS statements in Anthropic's Enterprise Frontier Safeguards (EFS) CloudFormation template for a customer-held Amazon S3 bucket. Ingest and maintenance receive `kms:GenerateDataKey` and `kms:Decrypt`, and read receives `kms:Decrypt`. All three statements carry this condition:

```yaml
Condition:
  StringEquals:
    kms:ViaService: {"Fn::Sub": "s3.${AWS::Region}.${AWS::URLSuffix}"}
```

The condition means those roles can use the bucket's KMS key only through Amazon S3. The media erasure role is given no KMS permission at all.